An orchestra's rehearsal-planning assistant needs a small wording fix in its lead agent's system prompt. The developer hesitates, because a colleague has been experimenting with the room-booking helper, and re-saving the lead might pull in the unfinished version.

It won't, provided that the update leaves the list out. In Claude Managed Agents (beta), the agents that a lead references in `predefined_agents` are pinned to specific versions, and an update that doesn't send the list keeps the versions already pinned. The rule holds for agents listed under `subagents` and equally for those listed under `workflows`.

Send the prompt change without `predefined_agents`. Be careful with code that resends the whole configuration: when an update does send the list, an entry such as `{"type": "agent", "id": agent.id}` with no `version` is pinned to that agent's latest version.